**`client.organization.spend_limits.effective.list` (Anthropic Python SDK)**

`client.organization.spend_limits.effective.list(**params)` lists the effective spend limits of an organization. This Anthropic Python SDK method issues GET /v1/organizations/spend_limits/effective and returns `SyncPageCursor[SpendSummary]`, so each item has the type `SpendSummary`. It is the only method on the `effective` accessor, and it takes keyword parameters (`**params`) with no positional ID.

```python
limits = client.organization.spend_limits.effective.list(**params)
# SyncPageCursor[SpendSummary]
```